F6 is the key for moving between areas in the editor of Claude Slides, the presentation template for Claude artifacts. The editor has five areas: the toolbar at the top, the slide being edited, a formatting toolbar that floats over the selection, the list of slide thumbnails, and the properties panel. F6 goes to the next area and Shift+F6 to the previous one. Cmd+F6 on Mac, or Ctrl+F6 on Windows, works in place of F6, with or without Shift. Each area remembers where you last were. F6 is paused while a menu, pop-up, or dialog is open, and while you're presenting.